**If I install several Claude for Legal plugins, do I have to describe my company to each one separately?**

No, the basic company facts are entered once. Claude for Legal, Anthropic's set of reference agents, skills and data connectors for legal workflows, uses a single Company Profile that all of its plugins share. The first plugin you set up writes that profile, and every other plugin reads it. The blank form is in Anthropic's claude-for-legal GitHub repository at `references/company-profile-template.md`. If you set up one Claude for Legal plugin today and add a second one later, the first creates the Company Profile and the second reads what the first wrote.